Diego is writing a chat bot that posts a short note to his team whenever the preset behind Claude's code-running domain list is swapped, and he needs to know every value his parser may meet. The data comes from the Claude Compliance API: `GET /v1/compliance/activities` returns `ClaudeOrganizationSettingsUpdated` activities, whose `updates` array describes each changed setting. The type to match is `code_execution_domain_allowlist_template_changed`, which records a change to the organization's code execution domain allowlist template. Its `previous_value` (immediately before the change) and `current_value` (immediately after) each take one of four strings, `"custom"`, `"full_egress"`, `"package_managers"` or `"unspecified"`, or null.

```json
{
  "type": "code_execution_domain_allowlist_template_changed",
  "previous_value": "package_managers",
  "current_value": "custom"
}
```

Both fields are optional, so Diego's bot also needs a branch for an absent value.